**Steps to recover from a hook error, please**

*`helm install` for a Claude Enterprise MCP tunnel died on a hook. What now?*

Read the log of the setup Job first:

```bash
kubectl -n mcp-tunnel logs job/mcp-tunnel-setup
```

Find that message among the MCP tunnel setup errors and correct what it points to. If the Job's pod never started, ask Kubernetes about the pod and correct whatever the output names:

```bash
kubectl -n mcp-tunnel describe pod <pod>
```

After that, run setup again; that procedure says when to use `helm uninstall`. Throughout the recovery, don't delete the `mcp-tunnel` Secret or its namespace, since the Secret can hold a certificate authority already on the tunnel. These commands assume the install name `mcp-tunnel`, so substitute yours if it differs.